**When a contract can't be pulled from DocuSign**

Pasting the contract text or attaching the file directly is how a user supplies a contract that Claude cannot retrieve from DocuSign. This applies both when DocuSign has no connection and when the requested envelope cannot be found, and the same wording covers the two cases: "DocuSign isn't connected — paste the contract text or attach the file directly." Claude is instructed to fall back to that message by the contract-review skill of Anthropic's Small Business plugin.